**Does `anyone_with_link` in a sharing event just mean anyone in our company who has the link?**

It's broader than that. In the `audience` array of a `claude_artifact_sharing_updated` activity from the Compliance API (`GET /v1/compliance/activities`), an entry of type `anyone_with_link` means anyone with the link, anonymous viewers included, so the artifact is shared to the open internet. The array can hold three types of entry:

- `organization`: visible to the organization that owns the artifact.
- `users`: visible to an explicit allowlist of users.
- `anyone_with_link`: visible to anyone who has the link, including anonymous viewers.

Company-wide visibility, the thing you had in mind, is reported as `organization`. The array reflects the artifact's own audience after the change.